A scientist who wants a structured program for learning to do their work in an AI-fluent way, and who can spare roughly 3 hours, has an option on Claude Academy. The program runs to 40 lessons and is marked as beta. Anyone hoping for a credential should know that no completion badge is awarded at the end. The course is called AI Fluency for Scientists.